# Glossary for developers handling Claude Fable 5.2 conversation state

These terms come up when a Messages API integration stores, displays or reroutes conversations on `claude-fable-5-2`.

**Append-only history.** A `messages` array that only grows at the end. Editing earlier turns invalidates the thinking blocks that follow the edit, so Claude Fable 5.2 conversations should be kept append-only.

**Empty thinking block.** A `thinking` block without visible text. It still goes back to Claude Fable 5.2 unchanged, like every other `thinking` block, on every turn and together with tool results in a tool-use loop.

**`fallbacks`.** A parameter for re-running declined requests on another model. It is in beta on the Claude API and Claude Models on Google Cloud (Anthropic managed), with the `server-side-fallback-2026-07-01` header. An explicit list should name only the targets permitted for Claude Fable 5.2.

**`prefix_binding_mismatch`.** The entry to look for when code that builds `messages` itself is tested against `claude-fable-5-2` for edits to earlier turns. Each one needs a fix.

**Progress update.** Narration between tool calls. Claude Opus 4.8 and Claude Opus 5 deliver it in `text` blocks, whereas Claude Fable 5.2 uses `thinking` blocks. To display it, set `thinking.display` to `"updates"` (beta) or `"summarized"` and render the non-empty blocks.

**Producing account.** The account through which a conversation was generated. Replay a stored conversation through it or a linked account, because the API drops Claude Fable 5.2 thinking blocks that another account produced.

**`stop_details.category`.** The category attached to a declined request. Migrated code should handle all of its values.

**Switch to Claude Opus 5.** A router or fallback move from Claude Fable 5.2 to Claude Opus 5. The turns that follow run without Claude Fable 5.2's thinking blocks.